A `read_only` attachment of a memory store is enforced at three points in a self-hosted Claude Managed Agents sandbox (beta). First, the worker's `write` and `edit` tools refuse to write under the store's directory. Second, the worker uploads nothing from that directory. Third, the memory store endpoints reject a request that tries to write to the store using the session's `secret`, the per-session credential spelled `Secret` in C# and Go. Local changes made by another route, such as the `bash` tool, are stopped by none of the three.